Silence does not count as an answer when a user is asked whether a new event changes a matter's materiality. Leaving the classification as it stands is allowed, but the user has to say `no change` outright. The history entry then carries a `**Materiality check:**` line, showing either no change or a change from X to Y, followed by a `**Reasoning:**` line limited to one sentence. This requirement comes from the `/matter-update` skill in the litigation-legal plugin of Anthropic's anthropics/claude-for-legal repository.